Tomás manages only the employee organization at a company that sells a Claude-based library catalog assistant. Libraries using the product already have the added safeguards, and he can't work out what he is able to do himself to extend them to colleagues.

His part comes second. Customers having Enterprise Frontier Safeguards (EFS, in beta on Claude Platform) doesn't spare the company from linking its internal organization, the separate one for staff use of Claude. Linking calls for an admin of the organization that carries customers' traffic and of every organization linked to it. Tomás lacks those rights, so he asks a colleague who is an admin of both organizations to make the link, which can't be undone.

Once it exists, admin rights on the internal organization alone are enough for Tomás to set up EFS in the Claude Console.